**Q: Our marketplace keeps each plugin entry in its own JSON file. Anything to configure for `validate-plugins`?**

Set the `entries-dir` input. The `validate-plugins` action in anthropics/claude-plugins-community supports repos that store one entry per file, such as `.claude-plugin/plugins/<name>.json`, when you point it at the directory holding those files:

```yaml
        with:
          marketplace-path: .claude-plugin/marketplace.json
          entries-dir: .claude-plugin/plugins
```

The input defaults to `""`. Setting it enables two invariants, the action's fixed policy rules, that apply to per-file repos. I6 requires that `plugins/<x>.json` has `.name == "x"`, so each filename matches its entry. I7 requires that the pull request does not edit the assembled `marketplace.json` directly.